Parsing and validation happen automatically when the Claude TypeScript SDK handles structured outputs (JSON that follows your schema) with a Zod schema. The schema is first transformed by the helper `zodOutputFormat()`. Once Claude's JSON comes back, `client.messages.parse()` validates it and produces a value typed to match the schema. For a schema with two strings for contact details, a plan string and a boolean, logging that value prints an object like this:

```text
{
  name: 'John Smith',
  email: 'john@example.com',
  plan_interest: 'Enterprise',
  demo_requested: true
}
```

The property that carries it is `parsed_output`:

```typescript
console.log(response.parsed_output);
```